The Turf plugin for Claude Code, an infrastructure-as-code tool built on OpenTofu, includes three commands:

```
/turf:up
/turf:destroy
/turf:guide
```

The first deploys or updates the infrastructure in a configuration directory, the second tears down all infrastructure a configuration directory manages, and the third walks through Turf on real examples. Each of the three runs only when the user types it.